**Q: As an org admin, if I switch off web search in the Claude Console, what happens to Managed Agents sessions whose agents use it? I was told those settings don't reach agent sessions.**

They do reach them. The organization's web search and web fetch settings on the Console's Capabilities page (`https://platform.claude.com/settings/capabilities`) apply in Claude Managed Agents sessions too. After you turn a tool off, calls to it return an error result to the agent, and the session continues. An agent whose `agent_toolset_20260401` config has `web_search` set to `enabled: true` therefore keeps running, but its searches fail. The same holds for `web_fetch` when you turn that tool off.